`kubectl wait --for=delete pod` is the command that holds until the gateway pods of an old Claude Enterprise MCP tunnel marked "This is a beta tunnel" are gone. It runs right after the deployment is scaled to zero. On Argo CD, switch off automated sync before either command. Both use the old install's own name, `mcp-tunnel` by default.

```bash
kubectl -n mcp-tunnel scale deployment/mcp-tunnel --replicas=0
kubectl -n mcp-tunnel wait --for=delete pod --timeout=330s \
  -l app.kubernetes.io/instance=mcp-tunnel,app.kubernetes.io/component=gateway
```

A timeout after 330 seconds calls for `kubectl -n mcp-tunnel get pods` to spot a stuck pod before running the commands again.